The tunnel token and server certificate requirement is the same under both provisioning modes, programmatic and manual, for MCP tunnels on Claude Platform (research preview). The token authenticates the outbound connection made by cloudflared, the tunnel connector. The certificate is what the proxy, Anthropic's routing component, presents during the inner TLS handshake with Anthropic's back end. It has to be signed by a CA registered on the tunnel. The tunnel stack, meaning those two containers, needs both credentials at runtime.